**Showing users the text an answer cited**

An application that displays Claude's answer next to the passages it cited has to locate those passages in the response. In the Anthropic Go SDK, after a Claude API request that included `search_result` blocks (developer-retrieved text) with citations enabled, the cited text arrives attached to the answer's text blocks. Convert each content block with `AsAny()`, check for `anthropic.TextBlock`, and read the field named `Citations`:

```go
for _, block := range resp.Content {
    if tb, ok := block.AsAny().(anthropic.TextBlock); ok {
        fmt.Println("answer:", tb.Text, "cited:", tb.Citations)
    }
}
```